The hosting bill for a genealogy site keeps climbing. Every transcribed census record and obituary has a search vector used to find material for Claude's family-history summaries, and the index is outgrowing the server's memory. The developer considers deleting older records.

Quantization is an alternative. It converts the high-precision values in an embedding (a numeric representation of text), such as 32-bit single-precision floats, to lower-precision formats. Moving to 8-bit integers cuts storage, memory and costs by 4x, and moving to 1-bit binary values cuts them by 32x.

The site's vectors come from Voyage AI by MongoDB, an outside provider, since Anthropic has no embedding model. Quantization is requested with the `output_dtype` parameter, for example `int8` or `binary`. Only supported Voyage AI models enable it; the Create text embeddings reference for the Atlas Embedding and Reranking API lists which. The default, `float`, keeps the highest retrieval accuracy.